A scheduled run on Claude Managed Agents (beta) writes a report and then emails it. Does the email step make this an outside-systems job that should open with `user.message`? It does not. The run produces an artifact, and sending or posting the artifact later leaves that fact intact. The same reasoning covers a dataset or a PR, and it covers ordinary sessions as well as scheduled runs. Such work keeps its outcome, the rubric-graded goal, and starts with `user.define_outcome`.